**Q: Terraform shows a budget `amount` of "2500" for one of our Managed Agents deployments. So each session can spend up to $2,500?**

No, that is $25.00. In the Anthropic Terraform provider's `anthropic_beta_deployments` data source, `budget.limit.max_list_cost.amount` is expressed in minor units of the currency, which means cents for USD. So "2500" is $25.00, "500" is $5, and "50" is fifty cents. The value is written as an integer decimal string with no leading zeros. It is a String rather than a Number so that no float rounding is ever applied. The amount is the maximum list cost that a session created from the deployment may accrue.